Three months after launching a pet-grooming booking assistant on Azure, its developer wants to try a second Claude model beside the first. She worries that this means repeating the whole access and payment setup.

It doesn't, because Claude in Microsoft Foundry is arranged in two levels. The outer level is the Foundry resource, which contains the security and billing configuration. The inner level is the deployment, an instance of a model that your code calls through the API. One resource can hold one or more Claude deployments.

The order is resource first, deployments second. Since the grooming assistant already has its resource, she only needs to create another Claude deployment inside it. A brand-new project would begin by creating the Foundry resource and then deploy a model within it.